**Q: Where did "Allow all browser actions" go? I used to click it on the Claude in Chrome permission prompt in Cowork.**

It was taken off the prompt. Claude Desktop v1.32352.0, released 2026-08-17, removed the "Allow all browser actions" option from Claude in Chrome permission cards in Cowork. From that release, the way to grant access on a permission card was to allow each website instead. The change covered only the cards: the switch in Settings was left unchanged by that release, so its absence from the prompt doesn't mean that anything in your Settings was altered.